**Does the second deployment have to live next to the first one when I swap hosting options for Claude in Microsoft Foundry?**

No. Moving between Hosted on Azure and Hosted on Anthropic needs a new deployment, and you can place it in your current Foundry resource or in a fresh one. With the current resource, the endpoint URL and authentication stay as they are, and only the deployment name in `model` changes. A fresh resource requires pointing the application's endpoint and credentials at it too. In the Python SDK, the resource name is set on the client:

```python
from anthropic import AnthropicFoundry
from azure.identity import DefaultAzureCredential, get_bearer_token_provider

token_provider = get_bearer_token_provider(
    DefaultAzureCredential(), "https://ai.azure.com/.default"
)

client = AnthropicFoundry(
    resource="example-resource",  # changes only if you created a new resource
    azure_ad_token_provider=token_provider,
)
```